**Why the same data appears twice in an MCP `tools/call` result**

A flight search result in the Model Context Protocol (MCP), version 2026-07-28, can show flight `EX101` at `640` in two places. The first copy is a JSON string inside a `"type": "text"` item of `content`, and it exists for backwards compatibility:

```json
{ "type": "text", "text": "{\"flights\":[{\"flightNumber\":\"EX101\",\"priceUsd\":640}]}" }
```

The second copy is an object that matches the output schema (`outputSchema`) declared in the tool's definition, and its field is `structuredContent`:

```json
"structuredContent": { "flights": [{ "flightNumber": "EX101", "priceUsd": 640 }] }
```